**Q: I tend to mash Enter. Can that fire off a `/bug` report in Claude Code by accident? And who sees the output of `/list-agents`?**

A: Claude Code 2.1.328 addressed both commands. `/bug` now asks Yes or No before sending, so repeated Enters no longer send a report or open GitHub.

As for `/list-agents`, the same release changed it to show its list to you alone. Claude doesn't depend on your running the command, because it lists sessions itself when needed.